# Runbook: retiring a prototype on Claude Managed Agents on Amazon Bedrock

Use this runbook when a prototype built with the Anthropic Terraform provider on Claude Managed Agents on Amazon Bedrock is no longer needed.

**1. Confirm the target.** Read `workspace_id` in the provider block. On this platform its value names an Amazon Bedrock project, so check that it is the prototype's project.

**2. Take inventory.** The platform offers three resource types, all calling beta APIs, plus their data sources. Note what `terraform destroy` does to each:

| Resource | Result of destroy | Deletion protection |
| --- | --- | --- |
| `anthropic_beta_bedrock_agent` | Archived permanently | Yes |
| `anthropic_beta_bedrock_memory_store` | Deleted | Yes |
| `anthropic_beta_bedrock_memory` | Deleted | Only agents and memory stores are listed as having it |

Archiving an agent is permanent, so get agreement from its owners before continuing.

**3. Keep the resource blocks for now.** `deletion_protection` makes the provider stop with an error instead of destroying or replacing a resource. Removing a protected block doesn't lift it, which is where it differs from `lifecycle { prevent_destroy = true }`. The plan would fail and everything would stay in place.

**4. Turn protection off in its own apply.** Add this line to each agent and memory store, then run `terraform apply`:

```hcl
deletion_protection = false
```

The separate apply is required because the provider takes the value from state. A single apply can't both disable the protection and destroy the resource.

**5. Destroy.** Run `terraform destroy`. If the plan fails on a protected resource, nothing has been destroyed; return to step 4 for the resource that was missed.